**Writing test cases. List every way a workflow run can finish, please.**

For a running workflow run in Claude Managed Agents (beta), where a run is one execution of a workflow the agent wrote, cover five endings:

1. The workflow completes.
2. The agent stops the run.
3. The run fails.
4. The run's lifetime passes.
5. The session is archived.

Add tests for a path that is easy to forget: a paused run doesn't have to resume before it ends. An idle run can go straight to ended, for example when the agent stops it or the session is archived. In every case, the run's last event is `workflow_run.status_ended`, so your handler should accept it from either the running or the idle state.